Zero Data Retention (ZDR) on Claude Platform on AWS is turned on for an organization by contacting its Anthropic account representative. The platform's data retention policy is the same one that governs the first-party Claude API. A ZDR arrangement might leave some models out. Covered Models, among them Claude Opus 5.6, require 30-day data retention unless the organization qualifies to use them under ZDR.